TAMKO Building Products, a manufacturer of asphalt roofing shingles, connected Claude to four kinds of internal systems: SAP, Salesforce, the systems that record sensor data from its plants, and the SharePoint libraries that hold its manuals and procedures. According to CEO David Humphreys, the company made these connections using the Model Context Protocol (MCP) and Retrieval Augmented Generation (RAG).